The inventory-planner skill in Anthropic's Small Business plugin sets two rules about the level at which Shopify data is read. Stock is totaled across locations only if the owner sells from one pool; otherwise stockouts occur per location and a combined total hides them. Velocity, the rate at which an item sells, is measured per variant, because a shirt that sells fine in medium and never in XL looks healthy at the product level.